`policy-diff`, a skill in the regulatory-legal plugin of Anthropic's claude-for-legal repository, includes a "Change needed" field in the block that it has Claude write for each requirement matched to a company policy. The skill requires this field to be specific. Its own example of an acceptable entry is "add a paragraph on X", and its example of an entry that is too vague is "update the policy". The template line reads:

```markdown
**Change needed:** [specific — "add a paragraph on X" not "update the policy"]
```